**Q: New to MCP. Can I require at least one choice, and cap how many, when my server asks the user to select multiple options?**

Yes. The multi-select enum schemas for elicitation in SEP-1330 (an MCP proposal created 2025-08-11, now Final) have two optional number fields: `minItems` is the minimum number of items to choose and `maxItems` is the maximum. Both the untitled and the titled multi-select schemas accept them. This schema asks for one or two colors:

```json
{
  "type": "array",
  "minItems": 1,
  "maxItems": 2,
  "items": {
    "type": "string",
    "enum": ["Red", "Green", "Blue"]
  }
}
```

SEP-1330 records the design as accepted, so confirm present requirements in the current MCP specification.